Tomás teaches an evening programming course. His students assume that AI systems able to carry out multi-step work must rest on elaborate machinery, and he wants a working example that shows how simple the base can be.

The `agents` project in the anthropics/claude-quickstarts repository on GitHub fits the lesson. It demonstrates how to build effective agents with the Claude API, and its stated point is that sophisticated AI behaviors can emerge from a simple foundation: "LLMs using tools in a loop," where an LLM is a large language model.

For background reading, the project's README links to Anthropic's engineering article on building effective agents, at https://www.anthropic.com/engineering/building-effective-agents. Tomás can assign the article and then walk the class through the `agents` code as a demonstration of the tools-in-a-loop idea.